A small studio's founder pays for a Team plan, one contractor has a personal Pro subscription, and another accesses Claude through the API. The founder asks who among them can use the new version of the coding app and what each has to do. The redesigned Claude Code desktop app became available on April 14, 2026 to all Claude Code users on Pro, Max, Team and Enterprise plans, and via the Claude API, which covers all three of them.

Getting it depends on whether the app is already installed. Someone new to it downloads the app. Someone who already has it updates and then restarts the app to get the redesign.